Whether a company serves Claude to its own customers decides how it gets the Enterprise Frontier Safeguards (EFS) beta for its employees. If it doesn't, the standard EFS setup on Claude Platform is the path to follow. If it does, and it wants EFS for staff use too, it creates or links a separate organization for that use, which is the internal-organization route.